Owners, Primary Owners, and tenant administrators in Claude for Government can revoke any of the organization's admin API keys, which are the read-only credentials that scripts use for audit events and usage reports. Anthropic can revoke keys as well, for example one that has leaked. That applies to a key created in the organization admin portal and to a key created in the tenant admin portal.